**Running an agent every morning**

Some agent tasks are tied to the clock: a summary wanted each morning, say, or a check repeated once a week. What these tasks have in common is a recurring timetable that can be written as a cron schedule. In Claude Managed Agents, which is in beta, the feature for running an agent on such a recurring cron schedule is called scheduled deployments.